**I'm an admin on a Team plan using Claude Code on the web. Can I share an environment I built for myself, and where do I edit our org-wide ones?**

Release 2.1.277 made both clearer for Team and Enterprise plans. The environment picker gained two sections, Personal and Organization, and admins can now share a personal environment with the organization.

Editing happens in a different place from viewing. Opening an organization environment from the Code tab shows a read-only summary. To change one, go to Admin settings → Cloud environments.